**`Text` element in Claude Code mods**

`Text` draws a styled string and works everywhere. Its props include `color` (a theme key or a color such as `'red'`), `bold`, `dimColor`, `italic`, `maxLines`, and `wrap`. A `wrap` value is one such as `'wrap'`, `'truncate'`, `'truncate-start'`, `'truncate-middle'`, `'truncate-end'`, or `'clip'`. Claude Code v2.1.326 or later is required for `maxLines` and `'clip'`. The props `size`, `weight`, `mono`, and `tabular` require v2.1.299 or later, and on an earlier release a tree with one of them doesn't draw.

```javascript
Text({ children: ['Count: 0'] })
```